Only one accountant at a family-owned brewery knows how the books get wrapped up at the end of each month, and she is about to take a long holiday. She wants her stand-in to have instructions he can follow. The `/runbook` command in the Operations plugin from anthropics/knowledge-work-plugins creates or updates an operational runbook, meaning step-by-step procedures for a recurring task. The plugin's README gives this example:

```
/runbook monthly close process
```

After typing it, the accountant walks Claude through the process once. Claude documents it as a repeatable runbook with checklists, troubleshooting and escalation paths. Because the command also updates runbooks, she can return to it when the procedure changes. The walkthrough is sufficient for standalone use, and connecting a knowledge base and an ITSM tool "supercharges" runbooks.